**How each person starts using Box in Claude Desktop**

After an admin finishes adding Box for a Claude Desktop deployment on third-party inference, every user still has to sign in to Box before Claude can work with Box content for them. The sign-in happens in the browser, and it begins with the **Add** button beside the Box entry. That entry is listed under **From your organization**, which users find by opening **Plugins** in Claude Desktop.